**Q: I checked the server cert on our Claude Enterprise MCP tunnel and it's good for 60 more days. So auto-renewal is confirmed working?**

Not yet. A later expiry date doesn't prove that renewal works. On installs that use a setup token or your own certificate authority (CA), the daily renewal signs a new server certificate when 30 days or less remain, so your certificate isn't due for renewal.

Note the current date on the certificate and check again when that date is under 30 days away. While renewal works, the expiry date you read stays about 30 days away or more. A closer date, or one that has passed, signals a failure, and the troubleshooting topic "The server certificate expired or didn't renew" covers that case.